Testing a backup, in self-hosted Claude Managed Agents, means loading it into a second database called `<database>_restored` and then deleting that database. The deployment keeps running the whole time. If the load finishes with no error, the backup passes.

Never start a server on `<database>_restored`. That server would run the backup's unfinished turns again and would call your inference provider and MCP servers. If you use the Files API, it could also delete your stored files.